A `self_hosted` environment moves tool execution in Claude Managed Agents away from Anthropic's sandboxed container and onto a worker that the developer runs. Claude Managed Agents is a hosted agent in which Anthropic runs the agent loop and ordinarily provisions a container for each session, meaning each run of the agent. What `self_hosted` changes is where the tools execute. The choice belongs to the environment config, which is separate from the agent config that holds the tools, skills, model and system prompt.